**Sign in with Claude for MCP connectors**

Claude as a sign-in option is a beta feature for developers whose remote MCP connector has a Verified listing in the Connectors Directory. It lets a Claude user who is adding the connector inside Claude either create a new account in the developer's application or link an account they already have, using their Claude account to do it. The same Claude account then works when the person signs back in later.